Because the computer use tool is marked "Yes" under zero data retention, a developer automating order entry for a flooring distributor concludes that the model choice makes no difference. Her organization has legacy zero data retention (Legacy ZDR), and she is considering Claude Fable 5.1.

In the Claude API feature eligibility tables, "Yes" means fully eligible under the arrangement, with one condition for Legacy ZDR. With a Covered Model, which is a model that requires 30-day retention unless the organization qualifies for zero data retention, the "Yes" applies only if the organization qualifies to use that model under Legacy ZDR.

Claude Fable 5.1 is a Covered Model. Claude Fable 5.2, 5.1 and 5 and Claude Mythos 5.2, 5.1 and 5 aren't available under Legacy ZDR unless Anthropic expressly authorizes it, and Claude Opus 5.6 has its own eligibility check. She needs to confirm the model as well as the feature.